Appraisal certificates for a coin-auction site are supposed to come out as formatted PDF files. The developer named the PDF-making package in her Messages API request, then paused before shipping: she could not say where its scripts would actually execute.

The package is an Agent Skill, a bundle of instructions and optional scripts that Claude loads on demand, and Anthropic provides a pre-built one for PDF documents. On the Messages API, naming it is half of the setup. A complete request has two parts:

1. An entry in `container.skills` for each Skill, holding its `type` and `skill_id`.
2. The code execution tool.

The second part answers her question. Skills run inside the container that belongs to the code execution tool, so a request that lists Skills has to include that tool too. She adds it alongside the `container.skills` entry for the certificate request.